**Cleaning a skill folder before Anthropic scans it**

A stray `.DS_Store`, an archive, or a compiled or minified piece of code has to come out of a skill's folder if Anthropic will scan the skill. That is the case when the MCP server serving the skill to Claude is a directory connector, or a custom connector in an Enterprise organization where security scanning is on. System files, archives and compiled or minified code are the categories excluded by the files rule among the limits on scanned skills.